Each round of improving a Claude-powered app against a fixed eval ends with a decision to keep the change or revert it, and that decision means something only if the score movement reflects the change. Below a certain effect size, chance mostly settles the verdict. That threshold is the eval's noise floor. A team that wants smaller improvements to register has two ways to lower it: run every case more times (more reps) or enlarge the set of cases.